**The terms are accepted. May I email the "you now have ZDR" announcement today?**

*Our admin signed off this morning, and I've drafted a note to the customers whose requests we send to Claude.*

Hold the email for now. Acceptance is one step toward offering zero data retention (ZDR) to your customers, whom Anthropic calls end customers. Four things must be true before you tell a given end customer that ZDR applies to their Claude requests:

1. ZDR access is on.
2. You have recorded that the customer is eligible.
3. You have marked the customer as eligible.
4. You have moved the customer's traffic, which on Claude Platform means to a workspace with ZDR.

The last three depend on the individual customer, so check each name on your list against them before sending anything.